**`~/.claude/skills/` as the home of a shader-backdrop mod**

`~/.claude/skills/` is a directory from which Claude Code loads mods when a session starts. A mod that animates the Desktop app's Code tab backdrop (v2.1.326 or later) can live there, as in `~/.claude/skills/glow/`. Saving one of its files, such as `glow.ts` or `register.js`, reloads the mod in the running session. Should the change not appear within a few seconds, send a message to load it. Moving `glow` out of the directory and starting a new session turns the mod off.